**A valid signature isn't enough for an MCP server**

A token can carry a correct signature from your own authorization server and still be intended for some other service. A protected Model Context Protocol (MCP) server guards against that with an exact comparison against either its own URL or an identifier the authorization server reserves for it alone. A value like `api`, used by several servers, is unacceptable for this purpose. The check, to be made on every token, is validation of the audience.